**Worked example: following a multiagent session to its cap**

A team runs a Claude Managed Agents (beta) multiagent session with three threads and a session budget, a hard limit on list cost (spend priced at public list rates). Here is what their client sees as the limit arrives.

1. The shared cap is reached. Thread 1 pauses at `budget_reached`. Thread 2 has a request in flight and completes it, since threads pause on their own and not in unison.
2. Thread 3 is waiting on `requires_action`. At the session level the client reads `requires_action`, even though thread 1 is paused for budget reasons. A pending ask takes precedence over the cap in the session's report.
3. The client answers thread 3. That answer is a settle event, which closes out work already under way, so the budget does not block it. The result is recorded without a new model request, and the session stays paused at its budget.
4. The client tries a `user.message`. Because that event would begin new work, it receives a 400 error listing what is accepted: `user.tool_confirmation`, `user.tool_result`, `user.custom_tool_result` and `user.interrupt`.
5. The client raises `max_list_cost` above `usage.list_cost`, and the work paused by the budget resumes.

Step 5 has one exception. Had the session's usage come to include a model with no list price, the platform could no longer measure spend. The session could show the same `budget_reached` stop reason, but the budget change would be rejected, and only removing the budget would resume it.